The head of operations at a small publishing house has heard that teams split work among several AI agents, with one coordinating the others. Her tasks are not programming tasks, and she is wary of talks that report only successes. She wants a structure that applies outside software and a frank account of what failed.

Kenta Yamamoto's Code with Claude session, "Code less, query more with sub-agents and data," addresses both points according to its description. It shares an Orchestrator + Sub-agent pattern that is described as scaling beyond coding, and it includes an honest log of wins and misses. The material comes from the 30 days Yamamoto, Chief Innovation Officer and Co-Founder at primeNumber, spent going all in on Claude Code sub-agents. The session runs from 14:00 to 14:30 on the Founder stage, in Japanese.